Experimental extensions, as defined in SEP-2133 (the Model Context Protocol proposal titled "Extensions," created 2025-01-21 and now Final), are an incubation pathway. They give MCP Working Groups and Interest Groups a place to discover needs, prototype ideas and work together on extension concepts before anyone submits a formal SEP. Companies can collaborate across organizational lines under neutral governance, with clear anti-trust protection and clarity about IP. SEP-2133 is kept as a historical record, so the current MCP specification is authoritative for later changes.